**Who said what: Figma staff on Claude**

Anthropic's case study of Figma, the collaborative design and development platform, quotes several Figma employees. Three of them are profiled here. Figma Make, mentioned below, is Figma's Claude-powered product for creating interactive prototypes and apps.

**Alex Mullans, a product manager at Figma,** spoke about process and about model selection. On process, he said the traditional handoff between design and development causes friction: "There's back-and-forth where the developer returns saying 'here's what I built,' and it doesn't match the original vision." The case study's response is that Figma's platform draws design and development closer, to keep up craft and quality from start to finish. On selection, Figma was looking for a model able to write high-quality code while grasping design intent and aesthetics. Mullans said: "We regularly evaluate various models. Claude consistently delivers the right combination of speed, accuracy, and understanding user intent."

**Holly Li, product manager for Figma Make,** gave a personal example. She had spent 30 hours teaching herself React in order to build her website. With Claude, she said, she refactored and improved all of that code in a single day, and she added features she had always wanted but couldn't implement herself.

**Loredana Crisan, Chief Design Officer at Figma,** commented on a specific model, Claude Opus 4.6. She said it generates complex, interactive apps and prototypes in Figma Make with an impressive creative range. In her words, "The model translates detailed designs and multi-layered tasks into code on the first try, making it a powerful starting point for teams to explore and build ideas."